`instructions` on a `memory_store` resource in a Managed Agents session (beta Claude API) is guidance for the agent on how to use that store, given per attachment. It is optional, limited to 4096 characters, and rendered into the memory section of the system prompt. A second field, `description`, also reaches the agent's system prompt; it holds the store's description and is an empty string if the store has none.